**What should go in our logs when Claude refuses something? We're on C# and PHP, if naming matters.**

Record two values for every Claude API refusal: the refusal category and `model`. Together they show you which prompts and which models produce refusals. Naming does matter, because the category field is spelled differently by SDK language:

| Where | Field |
|---|---|
| Claude API response | `stop_details.category` |
| Java and PHP | `stopDetails.category` |
| C# and Go | `StopDetails.Category` |

So your C# service logs `StopDetails.Category` and your PHP service logs `stopDetails.category`. Allow for `null` in that value, since a refusal that maps to no named category has none.